# A conversation about why lowering `max_tokens` left advisor spend unchanged

Two engineers run an agent on the Messages API with Claude Haiku 5.5 (`claude-haiku-5-5`) as the executor, the model doing the task, and `claude-opus-5-6` as the advisor it consults through the beta advisor tool.

**Priya:** I cut the request's `max_tokens` in half, and the advisor's token counts didn't move.

**Tomas:** That parameter bounds executor output only. To cap the advisor, put `max_tokens` on the `advisor_20260301` tool definition. Managed Agents doesn't offer that option, but we call the Messages API.

**Priya:** Then our task budget should have limited it.

**Tomas:** It can't. A task budget applied to the executor isn't drawn down by advisor tokens.

**Priya:** How much does the advisor normally write?

**Tomas:** Typically 400 to 700 text tokens, or 1,400 to 1,800 once thinking is counted. The saving comes from that split: the advisor gives guidance, and the executor generates the full deliverable at its lower rate.

**Priya:** My dashboard charts the top-level `usage` fields.

**Tomas:** Those leave the advisor out, because its sub-inference has a different price. Go through `usage.iterations[]` instead. Charge `"advisor_message"` entries at the advisor model's rates and `"message"` entries at the executor model's rates.

**Priya:** One more. Suppose we hold a Priority Tier commitment on the executor model. Do the consultations get priority too?

**Tomas:** No, Priority Tier is applied to each model independently. Advisor calls run at that tier only if the organization has a commitment on the advisor model as well.